**Q: Do I need Prometheus for the Stage 6 Claude monitoring loop? We don't run it.**

No. Claude Academy's AI-native SDLC playbook asks for a metrics store that your detection script can query, and Prometheus is one option alongside your CI system's API or an equivalent. The detection script is the deterministic code that watches a metric and invokes Claude when it breaches its normal range.

Two more pieces of infrastructure are needed. One is read access to the repository. The other is a way to run Claude: either Claude Code running non-interactively in CI, or the Agent SDK if you want a service that receives webhooks.